Estimated tax already paid this year is something Claude is told to ask about ahead of any quarterly calculation in Anthropic's Small Business plugin. When the owner can't supply the figure, the instruction is to work out the total liability and say so, leaving the owner to deduct earlier payments on their own or confirm them with their accountant. The step is part of the quarterly path of the tax-season-organizer skill.